**Incident write-up: a planted instruction in a shared notes file**

*System.* A repository agent on the Claude API runs `claude-opus-5-6`, a model with preserved thinking, where edits to earlier content can invalidate later thinking blocks and cause a 400 error.

*How the text arrived.* Anyone on the team can edit `AGENTS.md`, so the agent delivers it only as a tool result. It declares `read_file` on the first request and answers Claude's calls to it. After a user message, it appends an `assistant` message with its own `tool_use` block, directly followed by a `user` message with the matching `tool_result`. Each file version gets a new pair and a new `id`, and older pairs stay. The second version contained injected instructions.

*Cleanup.*

1. The team overwrote the result's content but kept the block, which its `tool_use` requires:

```json
{
  "type": "tool_result",
  "tool_use_id": "toolu_app_agents_md_2",
  "content": "Removed."
}
```

2. They deleted every `thinking` and `redacted_thinking` block after the text's first appearance. Such blocks can repeat the text and can't be read or edited. `"drop_block"` was not enough, because the blocks would have remained in stored history. The conversation continued without that reasoning.
3. They reviewed all tool calls made after the poisoned result, in case a later turn had acted on it, and undid what needed undoing.

*Follow-up release.* The next release removed one tool for safety and reworded the system prompt for style. New conversations got both changes. Running conversations kept the `system` and `tools` of their last successful request, never an older version, so the rewording didn't reach them. The safety change did reach them, as an appended system message with a `tool_removal` block, sent with the beta header for that case.